**If my session dies mid-hillclimb, where is the progress kept?**

*My eval runs are long and I doubt the whole loop will fit in one sitting. Where does `/claude-api hillclimb` remember what it has tried on my Claude app?*

On disk. An eval hill-climbing loop spans multiple rounds and possibly multiple sessions, so its state is written to files that survive an interruption and give you a history to look through. When you start fresh, the default working directory is:

```
.claude/hillclimb/<flow-name>/
```

That location is a reasonable default and you can put the directory wherever it fits your repo. Inside it are the loop's state file, `_state.json`, a `baseline/` folder and one folder per round.